# Diagnosing a denied request to Claude on AWS and Google Cloud

Access failures share their status codes across platforms, but the thing to check depends on where you call Claude. Work through these steps.

1. **Separate 401 from 403.** A 401 `authentication_error` concerns the credential itself; an expired, revoked or malformed API key is the typical case. A 403 `permission_error` says that the key is not permitted to use the resource you named.

2. **For a 401, check the platform's credential.** With Claude Platform on AWS, the AWS credentials or the SigV4 signature may be wrong. With Claude Models on Google Cloud (Anthropic managed), look at the Google Cloud credentials.

3. **For a 403, start in the Claude Console.** Review your organization's access and the workspace settings. If you work in Claude Code or the Claude Agent SDK, ask whether the conversation you are continuing came from a different organization, since that can cause a 403 too.

4. **For a 403 on Claude Models on Google Cloud (Anthropic managed), check the Google side.** Google Cloud examines every request before passing it on to Anthropic. Confirm that `claude.googleapis.com` is enabled on the project and that the caller's IAM role allows the request.

5. **Read the 403 text on Google Cloud.** The words `Permission 'UNKNOWN' denied` mean that Google Cloud does not offer the route you called. Granting another IAM role cannot help, so examine the request's path.

6. **Treat a 402 as a payment matter.** A `billing_error` points at billing or payment information. AWS Marketplace holds those details for Claude Platform on AWS; otherwise, check them in the Claude Console.